To verify that a cron expression means what its author intended, compare it with the fire times that Claude Managed Agents (beta) returns for the scheduled deployment. With `0 20 * * 5` and `America/New_York`, an entry such as `"2026-05-09T00:00:00Z"` corresponds to Friday at 8 PM local time. Those entries should not serve as downstream deadlines, because execution is jittered to distribute load and an hourly deployment can fire up to 9 minutes late. The list is found on the deployment object at `schedule.upcoming_runs_at`.